# Decision guide: does this Claude for Outlook user have to log out?

Logging out of Claude for Outlook deletes three things: the user's saved Outlook conversations, their writing style, and what Claude has learned about their writing. An IT team fixing an LLM gateway or Foundry direct connection should tell users this before requesting a log-out, and should first check whether one is required.

| Situation | New sign-in? | What to do |
| - | - | - |
| Gateway with `gateway_api_format: anthropic`, and you changed the list returned by `GET /v1/models` | No | The add-in rereads the list whenever the pane loads. The user closes the Claude pane, selects an email, and selects the Claude button. If the menu stays missing for a listed model, they restart Outlook or reload Outlook on the web. |
| Same gateway, the list can't include Claude models, and you can serve Claude Opus 4.7 as `claude-opus-4-7` | Usually not | Signed-in users' messages usually go to that ID and work without the model menu. Later sign-ins need the ID for the "Enter model name" screen. |
| Same gateway, the list can't include Claude models, and you can't serve the ID on the `model` line of the failed message | Yes | The user signs in again and enters the exact Anthropic model ID of a supported model that you serve, such as `claude-opus-5`. |
| Foundry direct, after a new Microsoft Foundry deployment | Often | The user sends a message first. They skip the sign-in only if it works and they don't need the menu. |

In the third case, confirm the ID before anyone logs out. The add-in doesn't test it during sign-in, so a wrong ID goes unnoticed until a message fails.